Customer concentration figures drawn from QuickBooks can come out overstated, a problem that is most serious when they go to a board. The cause is duplication in the sales-by-customer summary: a customer that has sub-customers gets a parent summary row plus a total row with an identical figure, and the report's top-customer list includes the pair. Read naively, one customer occupies two places in the ranking. Anthropic's Small Business plugin names this Trap 3 in `quickbooks-report-traps.md`.